What the thread was doing decides how it goes idle when an error interrupts its restart in a Claude Managed Agents (beta) session with async tools. The error here is an `exhausted` one, a `session.error` event whose `retry_status` has the type `exhausted`, from outside a model request. If you had just answered the final call waiting on you, or the server was resuming a `running` thread, the idle reason is `retries_exhausted`. If the thread had been at `requires_action` and one of its calls still needs your answer, the reason is `requires_action` once more.